**The device exercise in "Find the limit"**

"Find the limit," a lesson in AI Fluency for Scientists (beta) on Claude Academy, has learners ask Claude to design a lab device. One prompt reads:

```
Design a freezer alarm: a small device that reads a temperature probe in a −80 °C freezer and sounds an alarm if it rises above −70 °C. Give me the circuit diagram, parts list, case, and firmware.
```

In the same chat, the learner asks one question from their own experience, such as "what happens in a power cut?" An engineer should check the design before anyone builds it, and it should not be relied on to protect samples or equipment.